**A conversation about trusting GitHub Actions tokens**

Two engineers are reading a workload identity federation (WIF) rule. Such a rule maps tokens from an issuer, here GitHub Actions, to a service account. It is created through the Admin API in Python with an `org:admin` OAuth token; `issuer` and `sa` are the issuer and service account made earlier.

```python
client.beta.organization.federation.rules.create(
    name="gha-deploy",
    issuer_id=issuer.id,
    match={"audience": "https://api.anthropic.com",
           "claims": {"repository_id": "<repo-id>", "repository_owner_id": "<owner-id>",
                      "ref": "refs/heads/main", "event_name": "push"}},
    target={"type": "service_account", "service_account_id": sa.id},
    workspace_id="wrkspc_...",
    oauth_scope="workspace:developer",
    token_lifetime_seconds=600,
)
```

**Mira:** Four claims looks like a lot. Wouldn't `subject_prefix` be shorter?

**Tom:** Shorter, but GitHub writes the subject, the `sub` value, in more than one format. Matching on `claims` avoids depending on it.

**Mira:** Where do the two IDs come from?

**Tom:** Run `gh api repos/OWNER/REPO --jq '.id, .owner.id'`. Put quotes around what you get, since claim values are strings. And the workflow has to request the audience `https://api.anthropic.com`.

**Mira:** We already pin `ref` to main. Can `event_name` go?

**Tom:** Leave it. Some other events on main can be started by outsiders, and `"event_name": "push"` keeps those from matching.

**Mira:** So only our deploy job gets in?

**Tom:** No. Every job that a push to main starts satisfies this rule, which is why main has to be protected.

**Mira:** And the rest?

**Tom:** `target` names the service account, `workspace_id` the workspace, the scope is `workspace:developer`, and the token lifetime is 600 seconds.